/draft-content is a skill in Claude's Marketing plugin. It drafts six kinds of material: blog posts, social media, email newsletters, landing pages, press releases and case studies. The drafts come with formatting specific to the channel and with SEO recommendations. In Claude Cowork's on-brand content workflow, it is the skill that users later customize and run on a schedule.